US-only inference is an option that Anthropic offers for Claude workloads that need to run in the US. Inference is the step in which the model processes a request and produces a response. According to Claude's pricing page, US-only inference is available at 1.1x pricing, and that multiplier applies to input tokens and to output tokens alike.